**The debug-zoom-integration skill and its triage order**

The GitHub repository anthropics/knowledge-work-plugins contains a partner-built Zoom plugin, a Claude plugin for planning, building and debugging Zoom integrations. Its workflows are written as skills, each defined in a SKILL.md file that opens with a block of metadata, called frontmatter, and continues with instructions for Claude. One of these skills, debug-zoom-integration, covers the stage after building. Its instruction reads: "Use this skill when the user already built something and it is failing." The stated goal is to debug broken Zoom implementations quickly.

Two of the frontmatter fields in `partner-built/zoom-plugin/skills/debug-zoom-integration/SKILL.md` are the skill's name and a `user-invocable` setting, which is `false`:

```yaml
name: debug-zoom-integration
user-invocable: false
```

The body of the skill begins with a triage order, meaning a fixed sequence in which Claude is to examine the possible places of failure. It has five steps:

1. Auth and app configuration
2. Request construction or event verification
3. SDK initialization or platform mismatch
4. Media/session behavior
5. MCP transport and capability assumptions

Auth and the configuration of the app come first in this sequence. The second step concerns how requests are constructed or how events are verified. Third is the SDK (software development kit), where the skill names two things to check: initialization and a mismatch of platform. Media and session behavior is fourth. The last position belongs to MCP (Model Context Protocol), covering both the transport and assumptions about capabilities.